**How do I uninstall a plugin from Claude? I tried one and it isn't helping.**

Removal happens from the plugin's own menu in claude.ai or the Claude desktop app. Start at your plugins list, claude.ai/customize/plugins/yours, and follow three steps:

1. Open the plugin.
2. Open its menu.
3. Select **Remove**.

That takes the plugin off your account. Watch for one exception on Team and Enterprise plans: a plugin your organization has installed as required is always on, so you can neither remove it nor turn it off.